Scope names in the Zoom Virtual Agent API are defined separately for each operation, and they are frequently granular. For that reason the Virtual Agent reference in the Zoom plugin, a partner-built Claude plugin in anthropics/knowledge-work-plugins, tells implementers to look elsewhere for the exact values: "Check the API Hub operation page for the exact scopes before implementation." The endpoint tables in that reference list methods, paths, summaries and operation IDs, without scopes.